To record test questions and their expected answers for an MCP server, each question goes in a `<question>` element and its answer in an `<answer>` element. The two are wrapped in a `<qa_pair>`, and all the pairs are placed under a single `<evaluation>` root:

```xml
<evaluation>
   <qa_pair>
      <question>Search for issues labeled as "bug" that were closed in March 2024. Which user closed the most issues? Provide their username.</question>
      <answer>sarah_dev</answer>
   </qa_pair>
</evaluation>
```

This XML layout is the evaluation file format read by `scripts/evaluation.py`, the harness in Anthropic's mcp-builder skill.